**Q: I assume the Simple Chat App demo in anthropics/claude-agent-sdk-demos calls the Claude Agent SDK from the browser, since it's a React app. Correct?**

No. The Claude Agent SDK is integrated directly on the server. Simple Chat App has three parts. The frontend is built with React, Vite and Tailwind CSS. The backend is built with Node.js, Express and WebSocket, using the `ws` library. The agent is the Claude Agent SDK, which the backend reaches through its wrapper file `server/ai-client.ts`. For production, the demo's README suggests going further and moving the SDK into a separate container or service, because the agent has access to tools like Bash, file system operations and web requests.